On a running club's race-results site, members log in with an email link or one of two outside accounts. A volunteer developer is adding Claude accounts as another way in, and his first draft places the control in the page footer.

Claude Platform OAuth provides a sign-in button for signing in with Claude, and its place is next to the application's other sign-in options. The control therefore moves out of the footer and joins the email link and the two outside accounts. Since the button shows the Claude name and logo, he also needs the rules for using them, which are the Linked Identity Terms at https://www.anthropic.com/legal/linked-identity-terms.

He should tell the club that Claude Platform OAuth is prerelease software in beta: it might not be suitable for production use, and its endpoints, parameters and behavior can change.